**Q: Despite the name, `subject_prefix` on an Anthropic federation rule is an exact match unless I end it with an asterisk. Have I got that right?**

You have. `match.subject_prefix` is compared with the `sub` claim of the verified JWT (JSON Web Token). The comparison is exact unless the value ends with `*`, in which case it becomes a prefix match.

Anthropic's example for the `anthropic_federation_rule` data source in its Terraform provider is:

```
repo:my-org/my-repo:ref:refs/heads/main
```

That value has no trailing `*`, so only a JWT whose `sub` is exactly that string passes. To accept any subject starting with a given string, the value needs the `*` as its final character. Any other populated fields in the `match` block must pass too.